**If the SHA-256 digest matches, the skill is safe to trust, right?**

A match doesn't tell you that. In the MCP Skills extension (`io.modelcontextprotocol/skills`), file digests establish consistency with the server's manifest, which is the list of the skill's files published in its entry. They do not establish trust in the skill's content.

A successful check shows that the bytes the host received are the bytes the server listed. The server publishes both the manifest and the files, so harmful instructions can verify just as cleanly as harmless ones. Hosts MUST still treat skill content as untrusted input, and host-side code execution or permission grants such as `allowed-tools` still require explicit per-skill user approval.